**`tool_addition` can only reference the wait tool**

A `tool_addition` block, one kind of mid-conversation tool change in the Claude Messages API, can't define the wait tool used by async tools. It can only refer by name to the wait tool's entry in `tools`, so that entry must be kept. The reference looks like this:

```json
{
  "type": "tool_addition",
  "tool": { "type": "tool_reference", "name": "wait" }
}
```